**I bid on public tenders in Europe now and then. Is there anything in the Claude marketplace for that, or would I have to build my own setup?**

There is a ready-made option called Cobrief, a plugin listed in the Claude marketplace on claude.com. Its listing describes two jobs in one line: "Search European procurement data and manage your tender pipeline." The first half covers looking through procurement data from Europe. The second covers managing the pipeline of tenders that a user is pursuing. Cobrief's page is at claude.com/marketplace/plugins/cobrief, and it carries an "Add to Claude" link that opens in a new tab.